**Q: My understanding is that with CMEK, everything Anthropic keeps is under our key, no exceptions. Is that correct?**

Not quite. Even with customer-managed encryption keys (CMEK), Anthropic may preserve specific records outside your key, under Anthropic-managed encryption. This is limited to three narrow cases:

1. Anthropic is required by law to retain the records.
2. There is an exigent risk of serious harm.
3. There is a violation of Section D.4 of Anthropic's Commercial Terms of Service, or of equivalent terms in the customer's other applicable agreement with Anthropic.

Safety screening metadata, which comes from Anthropic's automated safety scans and is not conversation content, is also retained under Anthropic-managed encryption.